**Q: Monthly Claude Team plan: are we billed at the start of the month or the end, and on what headcount?**

At the start. On a monthly Claude Team plan, your organization pays at the beginning of each billing cycle, and the amount is based on how many seats the plan holds at that moment. A seat is the paid place on the plan that a member occupies. The count that matters is seats, so a seat freed by removing a member mid-cycle stays available for you to give to a teammate. Changes that add cost during the cycle, such as adding members or upgrading seats, are handled separately with an immediate prorated charge.